When a Slack channel or workspace starts inheriting a Claude Tag setting that it used to store, an incomplete Terraform configuration is one cause. Five settings behave this way: `enabled`, `instructions`, `model`, `environment_id`, and `guest_policy`. Omit one and the apply erases what was stored, with no means of restoring it. To hold on to a value, declare it in `settings`, the argument that both the channel resource and the workspace resource require. The Claude Tag API behind these resources is in beta and open only to Claude Enterprise organizations.